**Choosing a workspace at token exchange**

A caller that exchanges an external OIDC identity for an Anthropic OAuth access token receives a token scoped to one workspace. If several workspaces are enabled on the rule used for the exchange, picking among them is the caller's job, and the choice is made at the time of the exchange. Only workspaces where the rule is enabled can be the token's scope. This is how tokens minted by a federation rule, the Claude API's `FederationRule` object, are scoped.